**Cheap ways to learn what you don't know**

Thariq Shihipar of Anthropic argues, in his July 6, 2026 "A field guide to Claude Fable 5: Finding your unknowns," that explainers, brainstorms, interviews, prototypes and references share one property: each is an inexpensive means of discovering what you didn't know before fixing it becomes expensive. He recommends opening a project by asking Claude to help find these unknowns, which he defines as the difference between what you give Claude and the actual constraints of the work. His editing of the Fable launch video with Claude Code shows how the kind of doubt shaped the request.

One doubt concerned accuracy. Shihipar knew that editing and transcribing video through code was something Claude could do, yet he could not say whether it would be precise enough. He responded by asking for an explanation: how transcription like Whisper worked, and whether he would be able to use ffmpeg to accurately cut things like ums or large pauses.

A second doubt concerned possibility. His aim was a UI timed with his spoken words, and he wasn't sure such a thing could be made. Here he asked for a prototype, a video that Claude would create from Remotion and a transcription, to see if it would work.

The third doubt concerned judgment. The footage looked a bit muted, which he knew came from color grading. He tried at first to have Claude generate a few variations to choose among, but he recognized that he didn't know what "good" color grading looked like. He then asked Claude to teach him the subject.